The Claude Cowork Product Guide from Anthropic advises users to give Claude Cowork the context it needs up front. It draws the line between strong and weak prompts in one sentence: "A good Claude Cowork prompt front-loads context; a bad one makes Claude Cowork guess." Front-loading here means putting the needed background into the request from the start. The guide illustrates the advice with pairs of effective and less effective prompts for four kinds of work.